**Q: I'm new to recruiting, and "structured", "competency-based" and "evidence-based" all sound like the same thing to me. How does Anthropic's interview-prep skill tell them apart?**

Each term covers a different aspect of the questions. In the design principles of the interview-prep skill, part of the human-resources plugin in anthropics/knowledge-work-plugins, "structured" concerns who gets asked what: all candidates for a role receive the same questions. "Competency-based" concerns what a question tests: questions are mapped to specific skills and behaviors. "Evidence-based" concerns the kind of question: the interview uses behavioral questions, such as "Tell me about a time...", and situational questions, such as "How would you handle...".